**Q: Is there an official MCP SDK, or just community libraries? And is it Python only, servers only?**

There are official ones, and they are neither Python-only nor server-only. The MCP project itself provides SDKs in multiple programming languages, and they cover both sides of the protocol: building MCP servers and building MCP clients. Python is one of the supported languages.

If Python is your choice, the MCP Python SDK lets you create a server with minimal boilerplate and define its tools through decorators, with the JSON schemas generated from your function signatures. A team working in another language should look for that language's official SDK before assuming that it has to switch to Python.